In the anthropics/commerce-agents repository, the merchant agent's marketing-campaigns skill covers campaigns that have run only a short window or spent little. It tells Claude to report them as too early to read and too early to reallocate budget on. Claude is also to give the date on which the campaign becomes worth reading, taking it from the campaign's dates and the local time Claude was given.